**Deciding centrally where plugins come from**

Teachers in a school district have started adding plugins to Claude Desktop from whichever marketplace a colleague mentions. Yuki, the district's IT coordinator, keeps a wiki page of recommended marketplaces that hardly anyone reads, and she wants an actual setting.

The managed configuration of Claude Desktop on 3P (third-party mode) has a Plugins category with two keys:

- `allowedPluginMarketplaces`, named "Plugin marketplaces" in the app
- `orgPluginSettings`, named "Organization plugin settings" in the app

The first matches her marketplace question, and the second is the place to look for the district's plugin settings. Both work with the Admin Console. The similarly named `allowedPluginMcpServers` and `deniedPluginMcpServers`, which allow or block plugin MCP servers, are in the Connectors category instead.